Henrik restores vintage lamps and writes every Etsy listing himself, in a voice he wants to keep. One brass desk lamp never seems to turn up when he searches for it. He wants a diagnosis and a priority, and he wants his wording left alone.

That matches check-listing-seo, one of five skills in the SEO Optimize Listing for Etsy plugin from the Claude marketplace. SEO, or search engine optimization, concerns how findable a listing is in search. The skill checks the SEO of one Etsy listing and says what to fix first and why, without rewriting the listing. It is meant for when a seller asks to check, audit, score or review a listing, or asks why it is not found.

After adding the plugin, Henrik can ask why his desk lamp is not found, then make the edits himself.